Seeing existing data in a new way pays off most when it leads to further research. So after Claude brings datasets together, a scientist can stay in that chat and request three options for data to gather, each paired with the question it would answer and the result that would come as a surprise. This follow-up is the final step of the hemoglobin exercise in AI Fluency for Scientists (beta) on Claude Academy.